A gym franchise tracks its regional organizations in two spreadsheets, one with UUIDs and one with IDs beginning `org_`. A developer has started a lookup table to convert between them before checking each region's record of Anthropic access events.

The conversion is unnecessary. On the Compliance API's endpoints for the Access Transparency transparency log (beta), the `organization_id` query parameter takes either the `org_...` tagged ID or the organization UUID. Each request reads exactly one organization's log. With a parent-organization key the parameter is required and names one enrolled child every time. With an organization-level key it is optional, and if sent it must name the key's own organization. A malformed value returns `400`, as does leaving it off with a parent key.

```bash
curl --fail-with-body -sS \
  "https://api.anthropic.com/v1/compliance/transparency_log/checkpoint?organization_id=$CHILD_ORG_ID" \
  -H "x-api-key: $ANTHROPIC_COMPLIANCE_ACCESS_KEY" \
  -H "anthropic-version: 2026-10-21"
```